A backend developer at a freight company once found a password pasted straight into a configuration file, weeks after it was committed. He now uses Claude Code daily and asks whether edited files can be checked for that kind of mistake while he works.

The Semgrep plugin for Claude Code does that check. It integrates Semgrep's static analysis engine directly into the Claude Code workflow and automatically scans files after every edit. Static analysis means examining source code without running it. The scans look for issues such as injection flaws, hardcoded secrets and insecure patterns, and a pasted password is a hardcoded secret.

Because the engine sits inside the workflow, he doesn't launch scans himself. He installs the plugin, runs `/semgrep-plugin:setup_semgrep_plugin` to configure Semgrep and authenticate his account, and each later edit triggers a scan.